**Claude Code features that stop when a gateway credential is active**

An active `ANTHROPIC_AUTH_TOKEN`, `ANTHROPIC_API_KEY`, or `apiKeyHelper`, the usual ways to authenticate to an organization's LLM gateway proxy, switches off two Claude Code features that need a claude.ai identity. One reaches the claude.ai transcription endpoint: voice dictation. The other pairs a live session with your account: Remote Control. That second feature has an extra condition. A non-Anthropic host in `ANTHROPIC_BASE_URL` disables it too, which means a claude.ai sign-in alone doesn't bring Remote Control back.